**Three ELA lesson arcs compared**

For English language arts (ELA), the `k12-lesson-plan-creation` skill in Anthropic's `anthropics/k12-teacher-skills` repository gives a typical arc for each grade band in `references/ela.md`. Each of the three arcs below is meant to be scaled to the teacher's request.

| | Grades 3–5 | Grades 6–8 | Grades 9–12 |
|---|---|---|---|
| Band name | Transitional Comprehension | Literary and Rhetorical Analysis | Rhetorical Sophistication and Sustained Argument |
| Phase 1 | Launch | Launch | Launch |
| Phase 2 | Close Reading | Close Reading | Close Reading |
| Phase 3 | Discussion | Structured Discussion | Academic Discussion |
| Phase 4 | Vocabulary | Vocabulary & Craft | Craft & Language |
| Phase 5 | Writing Task | Writing Task | Writing Task |
| Phase 6 | Exit Ticket | Formative Check | Formative Check |

All three have six phases, and the first, second and fifth carry the same names. The fourth shifts from words alone, to words with craft, to craft and language.

The arcs also differ in how the end relates to the beginning. A grades 3–5 lesson closes with an Exit Ticket. In grades 6–8, the Launch pairs a compelling question with a brief, unshared quick-write, and the Formative Check brings students back to it: "how has your thinking changed, and what evidence would you cite now?" In grades 9–12, the Launch question is precise and genuinely arguable, and students write on it alone before any discussion. Their Formative Check is an assessment of their own opening argument: "what evidence would you add or revise?"